**Q: `tools`, `mcp_servers`, `skills`: these all sound like "things the agent can do." How do they differ in Claude Managed Agents?**

Each is a separate field on the agent configuration in Claude Managed Agents (beta), with its own role. The `tools` field lists the tools available to the agent, and it combines three kinds: pre-built agent tools, MCP tools and custom tools. The `mcp_servers` field names the MCP servers, which provide standardized capabilities from third parties. The `skills` field supplies domain-specific context, delivered with progressive disclosure. You don't have to choose just one kind of tool, since a single `tools` list can mix a pre-built toolset such as `{"type": "agent_toolset_20260401"}` with MCP tools and with custom tools of your own.